A plain-language question carries more than search terms: it may name people, projects, teams or tools, contain decision words, status words or temporal markers, limit the time range, source or author, or rule something out. Anthropic's enterprise-search plugin has Claude separate these into five components, which are keywords (core terms that results must contain), entities, intent signals, constraints and negations. For entities, Claude draws on the memory system if it is available. This extraction is the second step of query decomposition in the plugin's search-strategy skill.